**Q: I'm new to Claude Code. My teammate left review comments on my pull request in our private Azure DevOps repo, and Claude seems to ignore them. Did I break something?**

Probably not. During a watch, which is Claude's ongoing work on your pull request after `/ship`'s review or after you type `/steward`, Claude can skip a reviewer's comments in a private repository on Azure DevOps or bitbucket.org. The fix is to allow that reviewer.

One exception applies: a session with a limited watch, such as one that uses a Claude API key or Amazon Bedrock, doesn't support adding a reviewer. If Claude Code printed a message about a rejected token or sign-in, that is a separate problem, fixed by replacing your saved token.